**Most APIs I've used take `page=2`, `page=3` and so on. Is that how I walk through a Claude Tag Bundle's Slack targets?**

It has a `page` parameter, but it isn't a page number. On the beta List Bundle Targets endpoint of the Claude API, `GET /v1/organizations/claude_tag/bundles/{bundle_id}/targets`, the optional `page` query parameter is an opaque cursor string, a token you copy from a response instead of building yourself. The loop goes like this:

1. Make the first request without `page`.
2. Read `next_page` from the response.
3. Send that value as `page` in the following request.
4. Stop when `next_page` is null, which marks the last page.

Page size is set separately with `limit`, from 1 to 100 with a default of 20.